**Design note: offering Claude Fable and Claude Mythos in a model picker**

Our internal tool lets engineers choose which Claude API model handles a task. This note covers the Fable and Mythos entries, which look alike in their limits and differ in who may use them.

**Stored values.** The picker stores aliases, the short model IDs that Anthropic recommends. The Fable group contains `claude-fable-5-2` (Claude Fable 5.2), `claude-fable-5-1` (Claude Fable 5.1) and `claude-fable-5` (Claude Fable 5). The Mythos group contains `claude-mythos-5-2` (Claude Mythos 5.2), `claude-mythos-5-1` (Claude Mythos 5.1) and `claude-mythos-5` (Claude Mythos 5).

**Labels versus IDs.** Users see dotted version names, while requests carry hyphenated ones. The whole-number releases end at the major version, as `claude-fable-5` and `claude-mythos-5` show. We keep label and alias as a fixed pair rather than deriving one from the other, because a guessed ID causes an API error.

**Access gating.** All six models are Active, but Claude Mythos 5.2, 5.1 and 5 are limited to verified organizations. The picker hides the Mythos group unless the deployment's configuration records that the organization is verified. The Fable group needs no such flag, since the verified-only marking does not appear on current Fable models, nor on Opus, Sonnet or Haiku.

**Size validation.** One rule serves both groups. Each of the six models accepts a 1M-token context window and produces up to 128K output tokens, so switching between them does not change the size check.